Tracking usage, cost, caching, and rate limits for each model and each API key falls under Monitor, while per-workspace control of API keys, members, token limits, and security falls under Manage. Prompt prototyping, skill and file uploads, and agent configuration belong to Build. Running agents on hosted environments, with vaults and memory, belongs to Deploy. Anthropic presents these four areas together on the Claude Platform page as "Your command center, with analytics and controls built in."